**Q: Any way to show a message to people when Claude Code starts up?**

Yes, the setting is named `companyAnnouncements`. Anthropic added it in Claude Code 2.0.32, and the changelog describes it as a setting "for displaying announcements on startup". The announcements therefore appear when Claude Code, Anthropic's agentic coding tool for the terminal and IDE, is launched. It was one of two changes listed for 2.0.32; the other un-deprecated output styles based on community feedback, reversing a deprecation made in 2.0.30.